**I closed my terminal halfway through an auth refactor in Claude Code. How do I get that exact conversation back? And does the same trick work for a session I ran in the cloud?**

For a specific session, use the Claude Code CLI flag `--resume` (short form `-r`) with the session's ID or name:

```bash
claude --resume auth-refactor
```

If you don't remember either, `--resume` can show an interactive picker where you choose the session. It also accepts the absolute path to a session's `.jsonl` transcript file in place of an ID.

Cloud sessions have their own flag. To resume a cloud session in your local terminal, run:

```bash
claude --teleport
```